An astronomy club's observation-log agent keeps one conversation open from dusk until dawn. At midnight an administrator changes the workspace's default processing location, and the developer asks whether the early and late entries are served from the same place.

In Claude Managed Agents the answer depends on `inference_geo`, an optional pin in the agent's `model` object that accepts `"us"` or `"global"`.

Without a pin, every model request follows the workspace's default inference geo as it stands when that request is served. Requests after midnight follow the new default, even within the same session.

With a pin, the geography is fixed for the session's whole lifetime and can't change partway through:

```json
{"id": "claude-opus-5-6", "inference_geo": "us"}
```

The pin needs a model that supports geographic inference pinning, or the request returns a 400. It must also remain in the workspace's `allowed_inference_geos`, or the running session refuses further turns.